Fresh objects under `safeguards-data/slab/` or `slab/`, arriving after you send non-sensitive test requests, are what you look for when checking Enterprise Frontier Safeguards (beta) on Claude Platform on AWS. In a bucket that no other workspace already sends data to, they indicate that your choice under **Sealed Safety Data storage** has taken effect. In a bucket that a second workspace is already using, they prove nothing about your change, so consult your Anthropic account team ahead of real traffic.